**Retrying a Claude Sonnet 5.6 refusal on an earlier Sonnet model**

When Claude Sonnet 5.6 declines a request, the request can be retried on the server against an earlier model, either Claude Sonnet 5 or Claude Sonnet 5.5. Developers who supply their own list of retry models can include the latter by its ID, `claude-sonnet-5-5`. This capability is called server-side fallback. It is a beta feature and is available only on platforms that support it.